When all an application needs from a Claude API stream is each new piece of text, it can skip the manual checks that look like this in TypeScript:

```typescript
if (event.type === "content_block_delta" && event.delta.type === "text_delta") {
  process.stdout.write(event.delta.text);
}
```

The Anthropic TypeScript SDK offers a shorter route, the stream's `text` event, which hands over only the delta string:

```typescript
// stream comes from client.messages.stream(...)
stream.on("text", (text) => process.stdout.write(text));
```